Scribe MCP, the Claude marketplace listing that connects Scribe to Claude, uses OAuth for authentication. It respects the permissions a user already has in Scribe. As a result, Claude sees only the teams, documents and workflows that are visible to that user, and nothing the user could not see in Scribe.